**`claude_science_featured_skills_default_changed`**

An `updates` entry with the `type` `claude_science_featured_skills_default_changed` records a change to the organization-wide default for featured skills in the standalone Claude Science desktop app. It belongs to a `ClaudeOrganizationSettingsUpdated` activity from the Claude API's `GET /v1/compliance/activities`. The boolean says whether featured skills not set individually are on for members. Null means there is no organization-wide default and the plan default applies; when `current_value` is null, the change removed the default. Below, a default is set where none existed.

```json
{
  "type": "claude_science_featured_skills_default_changed",
  "current_value": false,
  "previous_value": null
}
```